**We just hashed out a decision over a long Slack thread, everyone agrees, and now nobody wants to write it up. What do I say to Claude Tag, and should I start a fresh thread?**

Stay in the thread where the discussion happened and name the thing that is missing, whether that is the doc, the customer reply, or the ticket. For a record of the decision, post:

```text
@Claude turn this thread into a one-page decision doc: what we decided, the options we rejected, and why.
```

If what you owe is an answer to a customer, post:

```text
@Claude draft a reply I can send to the customer based on this discussion. Keep it under 150 words.
```

Claude Tag reads the discussion and posts the draft in that same thread.